**Zero Data Retention adopted after pairing Claude Tag**

Zero Data Retention, or another restricted compliance configuration, blocks Claude Tag when an organization adopts it after pairing a Slack workspace. Claude stops responding in Slack, and new pairings are refused. Nothing already stored is deleted by the change. To delete a workspace's data, disconnect that workspace, and repeat the step for each paired workspace.